**Q: Last night's run got `Local sessions are not available.` on every Compliance API local session request. What should the job do with its queue?**

Leave the queued session IDs in place and retry on the next scheduled run. When every call returns this 404, including the list call `GET /v1/compliance/apps/sessions/local`, the endpoints for sessions on users' machines are unavailable to your parent organization. The response doesn't depend on any session ID, and the condition can be temporary.

Should the response persist, contact your Anthropic representative and include the value of the `request-id` response header. Adjusting keys, scopes, or settings on your side has no effect on this error.